**On Claude Platform on AWS, can I enable the Compliance API with an API call, or is it UI only? What IAM permission does it take?**

Either route works. In the UI, a user with the Admin role opens the Claude Console, goes to the Compliance page at `platform.claude.com/data-controls/compliance`, and turns on the **Compliance API** toggle. Programmatically, you call Update Compliance Settings with AWS credentials. The IAM requirement is identical for both: your IAM principal needs the `UpdateComplianceSettings` action on `Resource: "*"`. That means the Console toggle is not a way around the permission. If you plan to use the toggle, check for both the Admin role and the IAM action before starting.